**When the Claude Tag API tells me a repository isn't available, I assume the error echoes back my entries exactly as I typed them. Is that right?**

Yes. The beta Claude Tag organization API returns `repository_not_available` with HTTP status 400 when an added entry names nothing available to the organization. The details object, `BetaRepositoryNotAvailableErrorDetails`, holds the error code and a `repositories` field, which is an array of strings. Each offending entry appears in that array as sent, and the entries keep the order in which they were sent. You can therefore match the strings in `repositories` against the entries in your own request to find the ones that named nothing available.